`claude_code.assistant_response` is an OpenTelemetry log event that Claude Code added in version 2.1.193 (June 25, 2026). It contains the model's response text, which is redacted unless `OTEL_LOG_ASSISTANT_RESPONSES=1` is set. If `OTEL_LOG_ASSISTANT_RESPONSES` is unset, it follows `OTEL_LOG_USER_PROMPTS`. As a result, deployments that were already logging prompt content began receiving response content once they upgraded. This value keeps logging to prompts only:

```
OTEL_LOG_ASSISTANT_RESPONSES=0
```